**`pr/authors` and `pr/opened_by`**

`pr/authors` is a fact for Claude Approvals conditions that holds the known authors of a pull request: the accounts that wrote or pushed a commit, and the account that opened the pull request. `pr/opened_by` holds just the account that opened it. An override, which is an alternative verdict under a condition, has a limit when it tests `pr/opened_by = bot:dependabot`: after someone else pushes to the bot's pull request, it stops lowering what the rule asks for.

```yaml
"ALL pr/authors = bot:dependabot"
"pr/opened_by = acme/release"
```